**Exam question with a model answer: Claude's thinking blocks and effort**

*Question.* A developer runs Claude Sonnet 5.5 on the Claude API with adaptive thinking, the model's default mode, in which Claude determines when and how much to think. She makes three claims. Assess each one.

1. "Effort only matters when thinking is on."
2. "To get adaptive behavior, I send `adaptive` in `output_config.effort`."
3. "At `high` effort, every request in my tool-use loop will contain thinking."

*Model answer.*

The first claim mixes up two parameters. The `thinking` parameter governs whether Claude reasons in thinking blocks ahead of its answer. The `effort` parameter governs the amount of work that goes into the entire response, including text and tool calls, so it has an effect with thinking on or off.

The second claim puts a value in the wrong field. The word `adaptive` belongs to thinking: it is a mode, and it should not be passed as an effort value. Claude Sonnet 5.5 supports five effort levels, which are `low`, `medium`, `high`, `xhigh` and `max`.

The third claim stretches a real tendency into a guarantee. Under adaptive thinking, effort shapes how often Claude Sonnet 5.5 thinks and how deeply. A higher level makes the model quicker to think and lets the thinking run longer, while a lower level allows it to handle simpler problems with no thinking at all. A tool-use loop adds an exception that holds at every level: when a follow-up request does nothing except process tool results, thinking can be skipped. A turn without thinking at `high` is therefore consistent with the effort setting working as intended.